# Annotated Listing: A Claude Fable 5 Lookup Table in Go

A service that routes traffic to several providers needs to know what Claude Fable 5 is called on each one. This Go file covers all seven platforms that offer the model. The map keys are the application's own labels, and the values are the real model IDs.

```go
package models

var Fable5IDs = map[string]string{
	"Claude API":                       "claude-fable-5",
	"Amazon Bedrock":                   "anthropic.claude-fable-5",
	"Amazon Bedrock (bedrock-runtime)": "global.anthropic.claude-fable-5",
	"Claude Platform on AWS":           "claude-fable-5",
	"Microsoft Foundry":                "claude-fable-5",
	"Claude Models on Google Cloud (Google managed)":    "claude-fable-5",
	"Claude Models on Google Cloud (Anthropic managed)": "claude-fable-5",
}

const (
	Fable5Released           = "2026-06-09"
	Fable5EarliestRetirement = "2027-06-09"
)
```

**Why seven keys for three strings?** Five platforms share `claude-fable-5`, and only the two Amazon Bedrock entries add a prefix. Keying by cloud vendor would break on AWS, where three offerings use three different IDs. Amazon Bedrock adds `anthropic.`, Amazon Bedrock (bedrock-runtime) adds `global.anthropic.`, and Claude Platform on AWS adds nothing.

**Why "earliest" in the constant's name?** Claude Fable 5 has the status "Active (legacy)". Its release date was June 9, 2026, and the commitment is that retirement happens not sooner than June 9, 2027, one year later. The constant holds a lower bound, so the name should not suggest a scheduled shutdown.

**What does the table leave out?** It says where to send a Claude Fable 5 request, and it does nothing about a classifier refusal. For that case, a developer can use the `fallbacks` parameter, which retries the request on another Claude model.